**The `thread` parameter**

`thread` in the beta Messages API works with a Thread, which is conversation state held by the server. `{"type": "create"}` asks the server to hold the conversation's state under the response's `id`. `{"type": "continue", "previous_message_id": ...}` resumes from that previous response, so only the new turn's messages are sent. The response shape is unchanged.

```json
"thread": {"type": "create"}
```

```json
"thread": {"type": "continue", "previous_message_id": "<id of the previous response>"}
```